**The `environment` list under `autoMode`**

An `environment` list under `autoMode` in Claude Code's `managed-settings.json` began to replace the built-in entries in Claude Desktop v6.6395.0 (2026-11-17), for third-party deployments. That matches what the list does in a terminal. Auto mode, the permission mode with a safety check, may judge some actions differently as a result. To keep the built-in entries, add `"$defaults"` to the list, alongside the organization's own entries:

```json
{
  "autoMode": {
    "environment": ["$defaults"]
  }
}
```